**Q: What goes in the settings file so my self-hosted Claude Managed Agents server will sign agent tokens for our MCP gateway? I'm unclear on audience versus URLs.**

Make two changes. List the receiver's hostname (here `mcp-gateway.example.com`) in `mcp.allowed_hostnames`, then add this section:

```yaml
agent_identity:
  issuer: https://agents.example.com
  key_file: /run/cma-server/agent-identity/signing-key.pem
  direct:
    audiences:
      - audience: https://mcp-gateway.example.com
        urls:
          - https://mcp-gateway.example.com
```

`issuer` is the URL where you publish your public keys, and `key_file` is the path to the signing key. Under `direct.audiences`, each `audience` identifies a single receiver, meaning an MCP server or gateway that checks tokens, and is written as an `https://` URL. The `urls` list beside it holds URL prefixes, which define the MCP servers allowed to receive a token for that audience. The example uses the same value for both.